So that an organization can stay compliant when its encryption key is unusable, Claude Platform keeps certain records independent of that key. These are audit logs, the Activity Feed, and telemetry network traffic, with OpenTelemetry as an example. Anthropic's key encrypts them, which places them outside the coverage of CMEK, the customer-managed encryption keys feature.